A graduate student in sociology finished a research interview on Claude Max in October 2026 and assumed that her data would stay with Anthropic's own staff. A friend who works as a reporter told her that outsiders might see it.

The friend has a point. The interview ran on Anthropic Interviewer, the research survey tool on consumer products such as Claude Free, Pro and Max. For sessions completed on or after September 29, 2026, Anthropic may share Study Participation Data (responses, survey or study metadata, associated account data and participation metadata) with select third parties, such as external researchers or journalists. The purpose is to support open research and inform public understanding. Such sharing is consistent with the choices she made during the session, where applicable, and an interview shared externally is first de-linked from her Claude account information.